Grace invited her brother by email to a family reunion budget she made as a Claude artifact. Days pass, and he says nothing arrived. He has never used Claude.

That explains it. With email invitations (beta on Pro, Max, Ultra, Team, and Enterprise plans), the invitee needs a Claude account with the exact address that was invited before they can open the artifact. Grace got no warning, because Claude doesn't tell the inviter whether or not the person has an account.

When someone missed the invitation email because they had no account yet, the fix has three steps:

1. Her brother creates a Claude account with the address she used.
2. Grace opens the artifact's Share menu and removes the invitation.
3. She invites him again.